Priya handles IT for an architecture studio and keeps an inventory of every add-on that the staff use. An office manager has asked to link Claude with the studio's Expensify account, and Priya's inventory has a column for the named functions that each add-on brings with it.

She finds the answer on the Expensify listing in the Claude marketplace. The listing offers the Expensify MCP server, which connects Claude directly to a user's Expensify account in order to search and analyze Expensify data. Under the heading "Tools," it names what the server provides, and there are three entries:

- `GetCurrentUser`
- `GetWorkspaceList`
- `Search`

Priya copies the three names into her inventory exactly as they are spelled, records the count as three, and files the entry under the Expensify MCP server.